**Q: I'm new to running on-call and worried about reporting overhead. If I've understood Anthropic's On-Call Kit properly, the on-call health numbers come out of the weekly handoff, so I don't need a separate report. Have I got that right?**

That's correct. On-call health, meaning incidents and pages week over week split by business-hours and off-hours, plus false pages, is a required section of every weekly handoff. The kit's `eval/replay.md` points to `skills/handoff/` for this (a skill is a markdown instruction file telling Claude how to do one job) and says measurement therefore costs nothing extra. The raw data is the paging audit trail, which is defined by rule 3a of the kit's CLAUDE.md.